The component apptweak-api-guidance is included in the AppTweak API plugin in the Claude marketplace. It explains the two AppTweak AI plugins and when each one applies. One is AppTweak API, the plugin that contains this component, which is meant for developers building on the AppTweak API. The other is the AppTweak plugin, which is meant for interactive analysis of AppTweak data.